**Coming from other REST APIs, I expect "not entitled" to mean 403 every time. Does the Claude API follow that convention?**

Only in part. Two kinds of missing access on the Claude API use other status codes.

A request for a model that your organization cannot use is normally a 404 `not_found_error`, the same response as for a model that does not exist. An `anthropic-beta` header value that your organization is not enabled for is a 400 `invalid_request_error`, with the same message as for a value that does not exist:

```
Unexpected value(s) `<value>` for the `anthropic-beta` header.
```

A 403 `permission_error` covers cases such as an operation that the credential's organization or workspace is not allowed to perform.